**Gone from the request, or still in it?**

Sort a compacted conversation into two piles before doing any arithmetic. One pile holds messages that no longer appear in the request, and their usage is yours to tally. The other holds whatever you still send, such as a newly written summary or recent messages you kept, and the server counts all of it without help. Only the first pile is subtracted from `total` to produce `task_budget.remaining` on the Claude API. The rule applies to client-side compaction under task budgets, the advisory token allowance for an agentic loop, in beta with `task-budgets-2026-03-13`.